Where should a departing member be removed: in the identity provider or through the Admin API? For a Claude Enterprise organization whose membership is managed by SCIM, only the identity provider can do it, and API removals fail with 400. Elsewhere, a key with `write:members` can remove any non-administrative member, which puts their purchased seat, if they had one, back in the pool. The reply carries the member's `id` beside `"type": "user_deleted"`, and the request that produces it is `DELETE /v1/organizations/users/{user_id}`.